Suppose a developer has written a server for processing documents, launches it with `uv run main.py`, and wants Claude Code to use it under the name `documents`. Because it is a Model Context Protocol (MCP) server, it gets registered from the command line by writing the chosen name and then the start command after `claude mcp add`:

```bash
claude mcp add documents uv run main.py
```